**What does a Claude API vault ID look like?**

*Found a few IDs in my notes and can't tell which one belongs to my Managed Agents vault. I guessed it would begin with "vault_". Also, how do I recognize a vault in a response?*

Look for `vlt_` instead. In the example response of the beta Retrieve a Vault endpoint (`GET /v1/vaults/{vault_id}`), the `id` is `vlt_011CZkZDLs7fYzm1hXNPeRjv`. The full word shows up elsewhere: the `type` field has the value `"vault"`. That same example has `archived_at` set to `null`, so code that parses the response should be ready for a null there. The `id` is the unique identifier you place in the URL path as `vault_id`.